Someone handling streamed arguments for a `strict: true` tool on Claude Mythos 5.1 may come across remarks about strict tool inputs in the Claude API streaming guides. Those remarks were written for models later than Claude 5.5, so they shouldn't be read as statements about Claude Mythos 5.1, Claude Mythos Preview or other models numbered 5.5 or lower. The notes in question appear on two pages, Fine-grained tool streaming and Streaming messages.